**Trying Code Mode from a terminal**

To have Claude batch tool calls into JavaScript without editing any settings file, start Claude Code with one environment variable set in the shell. Windows PowerShell takes two commands, one that assigns the value and one that launches Claude Code:

```powershell
$env:CLAUDE_CODE_EXPERIMENTAL_CODE_MODE = "1"
claude
```

A macOS, Linux, or WSL shell does it in a single line:

```bash
CLAUDE_CODE_EXPERIMENTAL_CODE_MODE=1 claude
```

The feature this enables is Code Mode, which is experimental, may change or be removed in any release, and needs v2.1.323 or later. Its switch is `CLAUDE_CODE_EXPERIMENTAL_CODE_MODE` with the value `1`.